**Which workspace operations Claude Platform documents for API use**

*Beginner here. What can I actually do with workspaces through the API? I was looking for a way to get rid of one.*

For that, look at the archive operation. Claude Platform's workspaces page, part of the Admin API (organization management) documentation, covers three operations on workspaces for API use: create, list and archive. It also covers member management for workspaces. Everything is at `https://platform.claude.com/docs/en/manage-claude/workspaces.md`. So you can make a new workspace, see the ones you have, archive one, and manage its members from code; check that page for the request details of each.